Attribution, tracing an effect to the change that caused it, has little to offer when the fixes concern independent dimensions and each is too small to register in the score. Coverage becomes the goal instead. Eval hill-climbing on a Claude-powered app therefore allows its usual limit of one change per round to be set aside knowingly, for a round that gets further than ten serial ones by adding minimal coverage for all uncovered dimensions together. That exception is the breadth pass.